Review, swap, trim and sell are each a move on a holding, and Claude is told never to express a connected platform's health flag on a fund in those terms. The flag should instead be written up as a matter to discuss. This wording requirement comes from `partials/rules/fund-health.md`, the file of fund-health rules in Claude for Financial Advisors, Anthropic's plugin of ready-to-run advisor workflows for Claude Cowork.